The simple name of a tool class is where the Anthropic Java SDK gets a tool's name. The SDK converts it from camel case to snake case and makes every letter lowercase, so `GetWeather` yields `get_weather`. Claude's tool calls carry the converted form, and `name()` on the beta `BetaToolUseBlock` type returns it. Annotating the class with `@JsonTypeName` replaces the derived name.

```java
static class GetWeather {
    public String location;
}

// For a call to this tool, prints: get_weather
IO.println(toolUseBlock.name());
```